An employee asks Diego, the administrator of a Claude Enterprise organization, why her daily cap differs from her teammates' caps. Diego needs to know whether someone set a cap just for her or whether she received it from a wider rule.

The Claude API's List Effective Spend Limits endpoint (`GET /v1/organizations/spend_limits/effective`) shows this in each row's `source` field, the scope from which the limit was inherited. In the example response, `scope` and `source` hold the same object:

```json
"scope": {"type": "user", "user_id": "user_01WxYzAbCdEfGhJkMnPqRsTu"},
"source": {"type": "user", "user_id": "user_01WxYzAbCdEfGhJkMnPqRsTu"}
```

A `source` of type `user` means that the row's limit is the member's own per-user limit. Other source types include `seat_tier`, `rbac_group` and `organization`. Diego can restrict the report to her tagged ID with the `user_ids[]` query parameter and read `source.type`. The endpoint does not support Claude Console organizations.